Three clusters serve one Claude Enterprise MCP tunnel, and after a member's test tool call only one has logged anything new. The test isn't finished. Have the member call the tool again, and check each cluster's proxy log within 2 minutes of every call, until all three show a new line. This rule covers hosts too, and is lifted when your procedure names the install to test. The line you're collecting is `request completed` from `mcp-proxy`. Research preview tunnels qualify from release 3.0.0.

```bash
kubectl -n mcp-tunnel logs -l app.kubernetes.io/component=gateway \
  -c mcp-proxy --prefix --tail=-1 --since=2m | grep "request completed"
```